No single percentage gives the cost of reading cached tokens across all Claude models, so a cost estimate has to start from the model in use. Claude Opus 4.6 and other models outside the lower tiers bill 10% of base input. Claude Sonnet 5.5, Claude Sonnet 5.6, Claude Opus 5.5 and Claude Opus 5.6 bill 5%. The lowest share, 2.5%, goes to Claude Mythos 5.1, Claude Fable 5.1, Claude Mythos 5.2 and Claude Fable 5.2. These three rates are the cache read prices of prompt caching.